A school district's systems administrator manages Claude Desktop on a standard deployment, not a third-party (3P) one. Staff ask for Claude to connect to Microsoft 365, and he had set the request aside, believing managed connector settings applied only to third-party deployments.

That changed in Claude Desktop v1.25927.0 (2026-08-04), which made `managedMcpServers` and `microsoftAuthBroker` supported on standard deployments as well. `managedMcpServers` is the configuration key for managed connectors. To give staff the built-in Microsoft 365 connector, he adds it to `managedMcpServers` through MDM, his device-management system. Updating the app does not enable it: the connector stays off unless configured, so staff get it only after his MDM configuration includes it.